A corporate paralegal remembers the filing details for some of her company's registrations and has only a vague idea about the rest. She wants to know what she will be asked for when the tracker is first built, and what happens to the gaps. The entity-compliance skill in Anthropic's claude-for-legal corporate-legal plugin sets an order for each jurisdiction where an entity is registered, domestic or foreign.

First, Claude asks whether she has a current compliance report from the registered agent, which the skill calls "the most authoritative source." If she has none, Claude asks what she knows about the filing type, due-date basis, last filed date and typical fee, and records what she provides. Anything she does not know gets the entry flagged `unknown`; Claude does not populate dates from a cached reference. Her next step for those entries is to confirm with the registered agent or Secretary of State.